**Getting a `claude -p` job running again after its login expires**

Suppose a script calling Claude Code in non-interactive mode fails with `Failed to authenticate: OAuth session expired and could not be refreshed`. The recovery depends on whether someone can sign in by hand. If so, start `claude` in that same environment, finish the `/login` flow, and run the script's command once more. If the job is automation where interactive sign-in isn't possible, give it a different credential: either authenticate with `ANTHROPIC_API_KEY`, or create a long-lived token using `claude setup-token`.